The `id` in the response to `POST /v1/agents` is the value that a later session request needs in Claude Managed Agents (beta `managed-agents-2026-04-01`). A session can only point at an agent that exists already, which makes agent creation the required first step. When the response reads `{ "id": "agent_abc123", ... }`, the body sent to `POST /v1/sessions` repeats that ID:

```json
{
  "agent": { "type": "agent", "id": "agent_abc123", "version": 1 },
  "environment_id": "env_abc123",
  "async_tools": { "type": "enabled" }
}
```